Dmitri wants a new dishwasher. He has nine browser tabs open across several shops and a scrap of paper on which he copies model names and prices. He keeps losing track of which tab showed which machine.

The product that fits is Claude in Chrome, which can be used to compare products across different websites. Claude Academy covers this task in a use case called "Compare products across sites". It is tagged Personal and listed at 15 minutes. Dmitri can reach it from academy.claude.com/use-cases, where Claude Academy gathers practical examples of working with Claude. The examples there are grouped under Claude.ai, Claude Cowork, and "More ways to use Claude", and this shopping comparison is in the third group with the other Claude in Chrome use cases.